**Start cheap or start strong? A garage-software disagreement**

Two developers at a company selling software to car repair shops can't agree. One wants to begin with an inexpensive Claude model and the other with a powerful one. Both positions match an established way of choosing a first model to test.

The efficiency-first approach begins with a faster, more cost-effective model such as Claude Haiku 5.5. A team upgrades only if a specific capability gap makes that necessary. The capability-first approach runs the other way: implement with a highly capable model, Claude Opus 5.6, and optimize for efficiency afterward.

The task decides between them. Turning thousands of mechanics' notes into tidy invoice lines is high-volume and straightforward, so efficiency-first suits it. Reasoning through an intermittent fault from a long repair history is complex work where intelligence matters most, so capability-first suits that feature.